# Troubleshooting: an MCP server returns error -32022

**Symptom.** A Model Context Protocol (MCP) client sends a request and receives a JSON-RPC error with code -32022. Over HTTP the status is `400 Bad Request`.

```json
{
  "jsonrpc": "2.0",
  "id": 1,
  "error": {
    "code": -32022,
    "message": "Unsupported protocol version",
    "data": {
      "supported": ["2026-07-28", "2025-11-25"],
      "requested": "1900-01-01"
    }
  }
}
```

**Cause.** In MCP specification version 2026-07-28, this response is an `UnsupportedProtocolVersionError`, and its code has the constant name `UNSUPPORTED_PROTOCOL_VERSION`. The server either does not know the request's protocol version or does not support it. A real version string can still trigger the error: a server may recognize an experimental or draft version and choose not to implement it. The `400 Bad Request` status is expected, because the specification says the HTTP status MUST be that value for this error.

**What to inspect.** Read `error.data`, which is required and has the shape `{ supported: string[]; requested: string }`. The `requested` string reports the version the client asked for, here `1900-01-01`. The `supported` array lists the versions the server accepts, here `2026-07-28` and `2025-11-25`. Compare that list with the versions your client implements.

**Where the fields sit.** The code and data are nested under `error`, not at the top level. `UnsupportedProtocolVersionError` is typed as an entire JSON-RPC error response that inherits from `JSONRPCErrorResponse`: it has `jsonrpc: "2.0"`, an optional `id` of type `RequestId`, and an `error` member with the fixed code and the structured `data`. `MissingRequiredClientCapabilityError` (-32021) is built on the same envelope, with its own required `data`.